**One host updated, another host missed**

Editing a single machine is not enough when two hosts, or two clusters, both run the stack for a Claude Enterprise MCP tunnel. Each of them needs the same work: a look at the proxy's server certificate, the line that maps the name to the MCP server, a review of the proxy settings, and applying the change to the running stack. Teams on Argo CD should switch off automated sync for the duration. Together these tasks make up adding a route.